**I keep seeing "Claude Desktop on third-party (3P)" in the Claude changelog. I'm new to this, so what does the 3P part actually mean?**

It describes where the model inference goes. Claude Desktop on third-party, shortened to 3P, sends model inference through a provider that your organization configures. Inference is the step in which the model processes a request and produces its response, so in 3P that step runs through your organization's configured provider. Anthropic's Claude changelog gave this description on Sep 17, 2026, when it announced that the built-in browser for Cowork and Code sessions had become available in Claude Desktop on third-party (3P).